A warehouse picking assistant runs on Claude in Microsoft Foundry. Its developer copied a common recovery pattern: when the quick request gets rate limited, remove the speed setting and send again. Here there is no such setting in the request to remove, so the resend goes to the same place at the same speed.

On Foundry, the deployment sets the speed. Fast mode, which gives up to 2.5x higher output tokens per second, has its own model IDs ending in `-fast`, and requests to those deployments leave out `speed`. Falling back to standard speed therefore means changing the target: catch the rate limit error from the `claude-opus-5-5-fast` deployment, then retry on a deployment of the standard `claude-opus-5-5` model.

Both deployments need to exist for this to work. The fallback also results in a prompt cache miss, because requests at different speeds do not share cached prefixes.